# Worked example: tracing which model a Claude Tag channel uses

An Enterprise organization runs Claude Tag, Claude in Slack. Its **Model** setting exists per scope, meaning a channel, a workspace, or the whole organization. The current values are:

| Scope | **Model** setting |
| :- | :- |
| Organization | a specific Sonnet model |
| Engineering workspace | **Inherit** |
| #support | **Inherit** |
| #design-review | a specific Opus model |

A scope with no setting of its own displays **Inherit** and uses its parent's model. Sessions in #support therefore start on the Sonnet model, passed down through the workspace. In #design-review they start on the Opus model, since a channel's setting overrides its workspace's. The line beneath each setting states the model in use and the scope that supplies it. The admin chose a specific model in the organization's **Model** row, and did not leave it unset, so that all scopes lacking an override stay on that choice.

The Owner now names Priya a channel manager for #support. This role exists on the Enterprise plan, and a Claude Tag admin could also have named her if that admin's role set **Identity & Access** to **Can manage**. On the channel's Configure page she can set its default model, repositories, connections, and plugins. She picks an Opus model.

Three outcomes follow:

1. A new session in #support starts on the Opus model.
2. A thread already in progress moves to it when anyone next posts there.
3. A thread in which someone earlier had Claude switch models does not move.

Priya confirms each case in the footer of Claude's replies, which names the model that handled the reply.